A paralegal responsible for renewal dates has an export of the company's registrations and wants it on record from day one. During `/ip-legal:cold-start-interview`, the cold-start-interview skill of the ip-legal plugin in Anthropic's anthropics/claude-for-legal repository tells Claude to seed the portfolio register. The condition is that the user shared a portfolio export or access to an IP management system. When she shares her export, Claude writes the register to:

```
~/.claude/plugins/config/claude-for-legal/ip-legal/portfolio.yaml
```

A colleague who has nothing ready to share gets a different result: Claude leaves a placeholder pointer that the portfolio tracker can fill later. The register is a separate file from the practice profile, which is written to `CLAUDE.md` in the same `ip-legal` config folder.